A support lead at a small software studio inherited a spreadsheet of identifiers copied from various configuration files, with no labels. She needed to pick out the ones that referred to the team's automated, non-human identities in their Claude organization so she could look each one up.

The prefix tells her. In the Claude API, those identities are called service accounts, and their IDs start with `svac_`. A full one looks like `svac_01SDCCSbTxrXDpWc1phhtcfK`.

She filters the spreadsheet for values beginning with `svac_`, then passes each whole ID, prefix included, to the Get Service Account endpoint:

```
GET /v1/organizations/service_accounts/svac_01SDCCSbTxrXDpWc1phhtcfK
```

The response gives her the account's `name` and `description`, among other fields. Each request must use an OAuth access token with the `org:admin` scope; an Admin API key is not accepted by this endpoint.